Hana writes a shared Terraform module for a university's departments. It should report two things for each Slack channel: where the decision to switch Claude on was made, and where the choice of environment for Claude's sessions was made. She wonders whether she needs separate logic for each.

She can handle both against one set of names. In the Anthropic Terraform provider's `anthropic_beta_claude_tag_slack_channel` data source, which reads a channel set up for Claude Tag, `sources.enabled` and `sources.environment_id` have the same six read-only nested attributes. Each stands for a settings level that a value can come from:

- `default`
- `slack_channel`
- `slack_default`
- `slack_grid_channel`
- `slack_parent_channel`
- `slack_workspace`

For both `enabled` and `environment_id`, the nearest settings level that sets the value decides it. The provider is in public beta, so breaking changes may require updates to her module.